**`max_list_cost.amount` in a Managed Agents session budget**

`max_list_cost.amount` is the size of the spend cap in a Claude Managed Agents (beta) session budget, counted in whole US cents. The value `"500"` means $5, `"125"` means $1.25 and `"50"` means 50 cents. It must be a string, have no leading zeros and be greater than zero. A decimal form such as `"25.00"` is rejected. The field uses a string instead of a number so that float rounding is never applied to it.

```python
budget = {
    "type": "limit",
    "max_list_cost": {"amount": "500", "currency": "USD"},  # $5
}
```